A team running Claude Opus 5.6 might want to halve its base token price and gain speed while keeping the 1M context window, the 128K output ceiling, always-on adaptive thinking, the `medium` effort default, and the October 2026 reliable knowledge cutoff. All of those values carry over to a model priced at $2 input / $10 output per million tokens instead of $4 / $20, with Fast comparative latency instead of Moderate. That model is Claude Sonnet 5.6.